A solo developer behind a wedding-speech drafting site tags every log line with a hand-typed label such as "prod" or "test", copied from a config file that has drifted out of date twice. She wants each reply to state for itself where the call ran.

The Claude API reports this in the `anthropic-workspace-id` response header, which arrives next to `request-id` and `anthropic-organization-id`. A workspace is a division of an organization's API usage, and the header holds the `wrkspc_`-prefixed ID of the one that the request's API key or access token resolved to. The organization's default workspace is reported the same way, by its own ID.

```http
HTTP/1.1 200 OK
request-id: req_018EeWyXxfu5pfWkrYcMdjWG
anthropic-organization-id: 0d0e7a3b-52f1-4c7e-9a51-3f6f2f7c1b9e
anthropic-workspace-id: wrkspc_01JwQvzr7rXLA5AGx3HKfFUJ
```

Logging that value replaces her manual label. The header is missing on Admin API requests and on failures before authentication completes, such as a 401 error.